The token counting endpoint of the Claude API supports context management, so it can preview how many tokens a prompt will use after context editing (beta) is applied. In the Anthropic Python SDK, pass the `context-management-2025-06-27` beta and the edits to `client.beta.messages.count_tokens`. This example uses tool result clearing, `clear_tool_uses_20250919`:

```python
response = client.beta.messages.count_tokens(
    model="claude-opus-5-6",
    messages=[{"role": "user", "content": "Continue our conversation..."}],
    betas=["context-management-2025-06-27"],
    context_management={
        "edits": [
            {
                "type": "clear_tool_uses_20250919",
                "trigger": {"type": "input_tokens", "value": 30000},
                "keep": {"type": "tool_uses", "value": 5},
            }
        ]
    },
)
```